A litigation support specialist intends to feed a far bigger discovery collection into a wiki builder than the small example it ships with, and she asks what limit she will hit as the collection grows. The knowledge-wiki quickstart in anthropics/claude-quickstarts stores its wiki as plain markdown files in a Claude Managed Agents memory store, and it notes that each file in the store is capped at 100 KB. Two files reach the cap sooner on a larger corpus. One is the entity page for the main company. The other is `escalations.md`, the red-flags file. Both then have to be split into linked files. She should plan for that split when moving beyond the 8-filing `core` tier to a large collection.